**Where input, output and cache read counts appear**

To tell apart uncached input, generated output and input served by cache reads, look at the individual results returned by Anthropic's Admin API from `usage_report/messages`. Every result reports these three amounts as separate token counts. Cache reads are under `cache_read_input_tokens`, output is under `output_tokens`, and uncached input is under `uncached_input_tokens`. The Python sum below adds uncached input and output across a list of time buckets named `all_buckets`, leaving cache tokens out:

```python
total_tokens = sum(
    sum(
        result.get("uncached_input_tokens", 0) + result.get("output_tokens", 0)
        for result in bucket["results"]
    )
    for bucket in all_buckets
)
```